# Annotated diff: replacing a thinking budget on Claude Sonnet 4.6

This diff changes one Claude Messages API call in the Anthropic Python SDK from extended thinking, which uses a fixed token budget, to adaptive thinking, which uses an effort level.

```diff
 response = client.messages.create(
     model="claude-sonnet-4-6",
     max_tokens=16000,
-    thinking={"type": "enabled", "budget_tokens": 10000},
+    thinking={"type": "adaptive"},
+    output_config={"effort": "high"},
     messages=[{"role": "user", "content": prompt}],
 )
```

**The untouched lines.** Because the model stays the same, `model`, `max_tokens` and `messages` keep their values. Only the thinking configuration moves.

**The removed line.** Nothing was failing before this edit. Claude Sonnet 4.6 and Claude Opus 4.6 both still answer requests whose `thinking.type` is `"enabled"`. Extended thinking is deprecated on those two models, though, and that is the reason to migrate.

**The first added line.** The `thinking` object now holds only the type `"adaptive"`. The `budget_tokens` field is gone.

**The second added line.** Depth of thinking now has a new home outside `thinking`, in `output_config.effort`. The value `"high"` is not a conversion of 10000 tokens, and an old budget should not be translated into a level. Begin with the effort level recommended for the model, then compare levels on your own evaluations and keep the one they support.

**A side effect that the diff does not show.** The thinking settings are part of the cached prompt. The first request sent with the new settings therefore misses the prompt cache, and that miss is expected.